A developer speeding up a meeting-notes tool wants Claude to reuse the long formatting instructions sent with every transcript. While updating the tool's architecture notes, he looks up how that reuse is classified for data handling.

The feature is prompt caching on Claude Platform, which resumes from a previously processed prompt prefix. It is eligible for zero data retention (ZDR), with restrictions applying to Covered Models, and it is also eligible for HIPAA readiness. The applicable endpoint is `/v1/messages`.

ZDR eligibility covers both ways of enabling the feature. Automatic caching uses one `cache_control` field at the top level of the request, and explicit caching places `cache_control` on individual content blocks. He can therefore pick whichever suits the tool. His notes should record the Covered Models restriction alongside the ZDR eligibility, because that eligibility is conditional on it.